A recruiter named Odile compressed her interview-scorecard instructions for Claude late last night. She can't remember whether she selected the folder or the files inside it, and she wants to know before uploading.

Her instructions are a custom skill for Claude, meaning a folder with a `SKILL.md` file, and the ZIP she uploads needs that folder at its top level. Listing the archive shows how it is laid out:

```bash
unzip -l my-skill.zip
```

The thing to look for is the prefix. A correct archive lists the file as `my-skill/SKILL.md`. If `SKILL.md` shows up bare, with no `my-skill/` in front of it, she zipped the contents instead of the folder. To repair that, she goes to the parent folder that contains `my-skill` and zips again from there, with `zip -r my-skill.zip my-skill/` where the `zip` command is available.